Chargebee is a plugin in the Claude marketplace, where it carries the tagline "Live billing intelligence for your revenue team". Once added to Claude, it links the assistant to the user's live data in Chargebee. Four kinds of records are named in its listing: subscriptions, invoices, customers and payments.